Holding effort at `medium` for two Claude models gives a side-by-side view of score against price in agentic coding. One result was 86.6% for $0.84 USD per attempt, from Claude Opus 5.5, for which `medium` is the default effort. The other was 88.9% for $1.34 USD per attempt, from a single run of Claude Fable 5.2. Both numbers were produced on Anthropic's internal agentic-coding benchmark.